A logistics startup already buys its AI models through Amazon Bedrock and wants Claude to summarize delivery exceptions for dispatchers. The developer is unsure which SDK client to construct and what form the model name takes.

For Claude in Amazon Bedrock, the client in Anthropic's SDKs is `AnthropicBedrockMantle`. Model IDs on this integration begin with the prefix `anthropic.`, dot included. The summarizer therefore needs two things settled at the start: an `AnthropicBedrockMantle` client, and a model ID in the `anthropic.`-prefixed form.

A similarly named client, `AnthropicBedrock`, belongs to the legacy `bedrock-runtime` integration and is a different one. The Claude in Amazon Bedrock documentation on platform.claude.com shows the `AnthropicBedrockMantle` client per language and covers authentication paths, feature availability and regions, which the developer should check for the startup's language and region.